# Worked example: planning a trip app with Amadeus Travel Builder

Suppose a developer wants an app in which a traveler names a destination, sees flight prices and browses things to do. The Amadeus Travel Builder plugin for Claude fits this kind of project: its marketplace listing describes it as a way to build applications on live Amadeus data through the Amadeus Travel Builder APIs, exposing flight search, tour and activity recommendations, real-time pricing and booking links, airport and city lookup, and other travel capabilities, with no API docs to read first.

The developer maps each screen to one of the plugin's components.

**Destination screen.** The traveler types a city name. `city-search` is for writing code that matches a typed keyword to cities and returns their coordinates, along with the IATA city code when a city has one. If the traveler has already picked a country, the match can be scoped to it; that scoping is optional.

**Flights screen.** Next come fares. `flight-search` is for writing code that searches flights, and a single call returns priced offers from multiple airlines. The app can offer one-way trips, return trips and complex multi-city itineraries.

**Activities screen.** Finally the traveler looks for things to do. `activity-search` is for writing code that calls the APIs for tours and activities. The screen could open with top activities at the destination and then show smart product recommendations filtered by criteria such as traveler type, interests and price.

In each step, the component's purpose is writing application code that calls the Amadeus Travel Builder APIs.